Two translators compare notes over lunch. Jonas asks which model Ana used for a tricky passage, and she realizes she has no idea. She also wants to try the passage again with a different one.

The Claude apps show the model currently in use on screen. On web and desktop, meaning claude.ai and Claude Desktop, its name appears below the text input. On mobile, in the iOS and Android apps, it appears at the top of the screen. Ana has her phone with her, so she should look at the top. To change models, she clicks the name of the model she is using. That opens the model selector, where she can switch to another available model. Back at her laptop, the same steps work, starting from the name shown under the text input.